**Testers keep throwing sports trivia and homework at our car insurance assistant built on Claude. What behavior should we design for, and is there a name for it?**

Anthropic's customer support agent guide files this under a task called "conversation management." In its car insurance example, that task has two parts: staying on topic, and redirecting off-topic questions back to relevant subjects.

The intended behavior for a question unrelated to insurance or cars is a two-step reply. Claude clarifies that it does not discuss unrelated topics, and it steers the user back to car insurance. A tester asking who won last night's game would be told that the assistant doesn't cover that and would be invited to return to their coverage questions.